Two awaits stand between a file ID and usable bytes when downloading from the Claude Files API in TypeScript. The first resolves to a response object, which still has to be read; the second extracts the content from it. The call behind the first is `client.files.download`, and the call behind the second is `response.arrayBuffer()`. Skipping the second leaves the program holding the response instead of the file's data. Both assume SDK 0.119.0 or later and no beta header, on a platform other than Amazon Bedrock or Google Vertex AI.

```typescript
import Anthropic from "@anthropic-ai/sdk";

const client = new Anthropic();
const response = await client.files.download("file_011CNha8iCJcU1wXNR6q4V8w");
const content = Buffer.from(await response.arrayBuffer());
```